The Common Room plugin's weekly-prep-brief skill has a fallback for users without a connected calendar. In that case it tells Claude to ask: "To build your weekly prep brief, I'll need your upcoming external calls. Please list them: company name, date/time, and attendee names." The user's answer supplies the list of external meetings that the weekly briefing will cover.